**A bare SHA-256 string for your CA replacement records**

Replacing the certificate authority (CA) of a server certificate you supplied to a Claude Enterprise MCP tunnel starts with writing down the old CA's fingerprint. The form you record is one unbroken run of lowercase hex, with no label in front and no colons between bytes. Change to the directory containing that CA's `ca.crt`, since the file is read by its relative name, and use this OpenSSL pipeline:

```bash
openssl x509 -in ca.crt -noout -fingerprint -sha256 | cut -d= -f2 | tr -d : | tr A-F a-f
```